A startup founder receives a neatly written memo on a branding question from a colleague who used an AI tool. He asks whether he can treat it as the final answer and move ahead without a lawyer.

If the memo came from the IP Counsel Plugin (`ip-legal`) in Anthropic's claude-for-legal repository, the answer is no. Its README states: "Every output is a draft for attorney review — cited, flagged, and gated — not a legal conclusion." The README divides the labor in two. The plugin does the working steps: it reads the documents, applies the user's playbook, finds the issues and drafts the memo. A lawyer does the rest, which means reviewing, verifying and deciding. The founder's next step is to put the memo in front of an attorney, because the decision belongs to that attorney and the memo is only the draft.